**Where `terminalSequence` works in Claude Code**

`terminalSequence`, the hook JSON field for terminal escape sequences, is written by Claude Code itself while it processes the hook's output. It therefore works even on events that discard `systemMessage` and `continue`, such as `Notification` and `StopFailure`. Claude Code writes the sequence only in an interactive session, and only while its interface is open; non-interactive mode with the `-p` flag and the Agent SDK ignore the field. The hook also must not run in the background, so leave `async` and `asyncRewake` off.